**Replaying events in the order they happened**

Kenji's nightly job copies new Claude activity into his team's log store, and he has been reversing each batch in code because the latest events arrive first. The Claude Compliance API can sort them for him. On `GET /v1/compliance/activities`, the `order` query parameter sets the sort direction by `created_at`.

With `desc`, the default, the newest activities come first. With `asc`, the oldest come first, and this direction is intended for incremental sync, where each run picks up from the previous position.

```http
GET /v1/compliance/activities?order=asc&after_id={last_id}
anthropic-version: 2023-06-01
```

The `after_id` and `before_id` cursors follow whichever order he picks. One caution applies: activities become queryable after a short ingestion delay, so `asc` with `after_id` skips late rows whose timestamps fall behind the cursor.